Content-block events are the Claude API stream events that deliver the content of a message, one block at a time. A content block is a piece of the message, such as text or a tool_use block. `content_block_start` fires when a text or tool_use block begins. `content_block_delta` brings an incremental content update and fires for each token or chunk. `content_block_stop` fires when the block finishes and marks it as complete.